**`keep-coding-instructions`**

`keep-coding-instructions` is an optional frontmatter field for Claude Code custom output styles, which are Markdown files that set Claude's role, tone, and format. Set to `true`, it retains Claude Code's section of built-in software engineering instructions next to the style's own instructions. Its default is `false`, meaning a custom style drops that section unless told otherwise. The section exists only in Claude Code's full system prompt, not in the shorter one that some models get.

```markdown
---
name: Diagrams first
keep-coding-instructions: true
---
```